**Q: How do I give a Claude Managed Agents agent Anthropic's xlsx skill plus one that I built?**

List both in the optional `skills` array of the Create Agent request (POST `/v1/agents`, in beta with `managed-agents-2026-04-01` in the `anthropic-beta` header), which sets the skills available to the agent:

```json
"skills": [
  {"type": "anthropic", "skill_id": "xlsx"},
  {"type": "custom", "skill_id": "<your skill ID>"}
]
```

Type `anthropic` is for Anthropic-managed skills. Its `skill_id` is 1 to 64 characters, and an optional `version` pins a particular version; leave it out and the latest is used. Type `custom` is for a user-created skill, identified by its tagged ID, which looks like `skill_01XJ5...`.